**Q: I saw that skill-creator has some kind of blind judging between two skill versions. My understanding is that I can skip it. Is that right?**

Yes. The skill-creator skill in Anthropic's claude-plugins-official repository describes blind comparison as optional. It requires subagents, and the skill says most users won't need it because the human review loop is usually sufficient.

It exists for cases where you want a more rigorous comparison of two versions of a skill, for example when asking "is the new version actually better?" An independent agent receives two outputs without being told which is which and judges their quality. Afterward, the reason the winner won is analyzed. The details are in `agents/comparator.md` and `agents/analyzer.md`.